**Q: Can I change the certificate option in place on the Claude Enterprise MCP tunnel install we already run, by editing its config and redeploying?**

The procedure is a replacement. You bring up a second install that uses the new certificate option, and you retire the one that is running. Phase one adds the second install, and phase two removes the first after the second passes the setup page's tool call test.

One exception moves the removal earlier. The first install comes out before the second is set up when three things are all true: the second install needs a certificate authority (CA) that isn't on the tunnel yet, another install uses the tunnel's second CA, and no other install except added hosts shares the first install's CA.